The `tres-onboarding` skill in the TRES Finance plugin for Claude Code tells Claude to wrap up with a summary once all eight steps are done or skipped where appropriate. Its template opens with "Onboarding complete for [Entity Name]!" and lists the wallets uploaded and the networks they span, on-chain data collection, balance validation with any outstanding issues, reconciliation status, the cost basis strategy, the contacts exported and imported, and the rollup rules set up.